Daniel, an automation engineer at a podcast network, wants one program on a Linux server to set up Zoom calls, attend them, capture what is said and notice lifecycle events.

His need matches the worked example in the Query Routing Playbook of the partner-built Zoom plugin for Claude, a `zoom-general` reference file in Anthropic's knowledge-work-plugins repository. The example query is: "Build a Linux bot that joins meetings, auto-creates meetings, streams transcript, and tracks lifecycle events." The recommended chain is:

- `zoom-general`
- `zoom-oauth`
- `zoom-rest-api`, for meeting provisioning
- `zoom-meeting-sdk`, for runtime join/control
- `zoom-rtms`, for the live transcript/media stream
- `zoom-webhooks`, for lifecycle notifications

Each of the last four skills answers one clause of the request. The chain includes both `zoom-rest-api` and `zoom-meeting-sdk`, the first to create meetings and the second to join them.